Two requests reach a legal-tech team on the same day. An account manager has a stack of documents that all concern one client and wants a single overview. A colleague has just one agreement, but it is very long. The team's current tool sends one document to Claude in one request, and the developers wonder whether they need two new designs.

One technique covers both cases. The Claude Cookbook's summarization guide recommends chunking with meta-summarization when you want to summarize a large number of documents, such as many related to the same client, or a single document that is very long. Chunking means breaking the text into smaller pieces and summarizing each one separately through the Claude API. The meta-summary is the combined summary built from those partial ones. The guide's Python example summarizes the chunks with `claude-haiku-5-5` and writes the final summary with `claude-sonnet-5-5`.